# Troubleshooting the Claude Tag Snowflake Connector

These entries cover problems that admins and members may meet after adding Snowflake from the **Claude's connectors** tab of Claude Tag's settings.

## The connect form won't accept `*.snowflakecomputing.com`

That text appears in the **Allowed websites** field only as a hint. Claude Tag can't save a wildcard under `snowflakecomputing.com`. Type the specific host of your Snowflake account, in the form `yourorg-youraccount.snowflakecomputing.com`, and click **Connect**.

## The saved host is wrong

Edit the existing credential:

1. Open **Organization settings > Claude Tag > Claude's connectors** and click **Snowflake**.
2. Find the credential's row in the **Access from** table, open its menu, and click **Edit**.
3. In the **Edit connection** dialog, change the value under **Allowed hosts**.
4. Click **Save**.

If you are searching that dialog for **Allowed websites**, note the label change: **Allowed hosts** is the same setting under a different name.

## It's unclear whether the connector is live

Ask Claude. Go to a channel where the connector is on, open a new thread, and post:

```text
@Claude what can you access from this channel?
```

Snowflake shows up among the listed services once the connector is live.

## Claude isn't using Snowflake in an older thread

New threads and existing threads behave differently. A new thread picks up the connector on its own. In a thread that already existed, ask Claude to use the service by name, for example by telling it to use Snowflake for the question at hand.